**Worked example: deleting a session resource on Google Cloud (Anthropic managed)**

A developer runs Managed Agents through Google Cloud (Anthropic managed) and wants to remove one resource from a session. The operation is Delete Session Resource, a beta endpoint of the Claude API defined as `DELETE /v1/sessions/{session_id}/resources/{resource_id}`.

On Google Cloud that path is appended to a longer prefix. The URL starts at `claude.googleapis.com`, names the project, the `global` location and the workspace, and then continues with `/invoke` followed by the endpoint path. The developer sets four variables: `ANTHROPIC_GOOGLE_CLOUD_PROJECT`, `ANTHROPIC_GOOGLE_CLOUD_WORKSPACE_ID`, `SESSION_ID` and `RESOURCE_ID`. For authentication, `gcloud auth application-default print-access-token` prints an access token, which goes into the `Authorization` header as a Bearer token.

```bash
curl https://claude.googleapis.com/v1/projects/$ANTHROPIC_GOOGLE_CLOUD_PROJECT/locations/global/workspaces/$ANTHROPIC_GOOGLE_CLOUD_WORKSPACE_ID/invoke/v1/sessions/$SESSION_ID/resources/$RESOURCE_ID \
    -X DELETE \
    -H 'anthropic-version: 2026-10-21' \
    -H 'anthropic-beta: managed-agents-2026-04-01' \
    -H "Authorization: Bearer $(gcloud auth application-default print-access-token)"
```

The endpoint answers a deletion with a `BetaManagedAgentsDeleteSessionResource` object. The developer's script needs the deleted resource's ID for its log, and the object offers it under two names. The script reads `session_resource_id`. It ignores `id`, because that field is deprecated and never differs from `session_resource_id`.